**Q: We build a lot of decks, so I'm curious what the applying-brand-guidelines skill in claude-cookbooks asks for in PowerPoint specifically.**

For PowerPoint, that example skill defines four slide templates. The title slide carries the company logo, presentation title, date and presenter. The section divider shows a section title on a blue background. The content slide has a blue title bar over a white content area. The data slide is for charts and graphs and keeps the color palette. Layout rules apply on top of these: 0.5-inch margins on all sides, the title in the top 15% of the slide, bullets indented 0.25 inches per level, a maximum of 6 bullet points per slide, and charts that use brand colors exclusively. The brand is the skill's sample company, Acme Corporation.